**The pages about self-hosted Claude Managed Agents won't show me their content. Can I switch this on myself, or am I missing a step?**

You can't enable it on your own. Access to self-hosted Claude Managed Agents is requested through your Anthropic account team, so contact them if your company hasn't been granted it yet.

Before you do, check whether one of the Claude Console organizations that you belong to already has access. If it does, there's nothing to request. Sign in to the Claude Console at platform.claude.com, switch to that organization, and then reload the page that you were trying to read.